**Resumable Messages model IDs by family**

Resumable Messages, in beta on Claude Platform under the header `resumption-2026-10-08`, works with models from five families:

- Fable: `claude-fable-5-2`, `claude-fable-5-1`, `claude-fable-5`
- Mythos: `claude-mythos-5-2`, `claude-mythos-5-1`, `claude-mythos-5`
- Opus: `claude-opus-5-6`, `claude-opus-5-5`, `claude-opus-5`, `claude-opus-4-8`
- Sonnet: `claude-sonnet-5-6`, `claude-sonnet-5-5`, `claude-sonnet-5`
- Haiku: `claude-haiku-5-5`

That makes 14 model IDs in total. With these models, the feature lets a request resume an unfinished turn by sending a resumption token.